A setup-created certificate authority (CA) needs two things on the correct tunnel when a Claude Enterprise MCP tunnel install gets credentials to correct a wrong domain or ID: room under the tunnel maximums, and a setup token. For room, an Owner checks **Certificates** on that tunnel, and if two other CAs there aren't revoked, an unused certificate must be revoked. For the token, ask the Owner. A Helm install then stores the setup token in a Secret.